**Reviewing a browser driver for exposed file paths**

Before shipping a custom driver for Claude's browser use tool, look for every string that could name a folder on the host. The beta browser toolset in the Python and TypeScript SDKs hides no local paths in dismissed dialog messages, failed download errors, member error text (a member is one browser action), or the line an action like `left_click` hands back. Review your refusals as well: the URL policy, the file policy and the `confirm` approval callback can each produce a `ToolError`, and its text is forwarded unchanged.